Lena maintains a museum kiosk made in Unreal where visitors talk to a remote guide over Zoom. She is writing the code that runs when a visitor walks away, and an app update is scheduled for next month. She wants to know what both jobs should include.

Both are covered in the cleanup and upgrade step of the Meeting SDK Unreal preflight runbook, which ships in the Zoom plugin of Anthropic's knowledge-work-plugins repository. For shutdown, it says to leave the meeting and release SDK resources cleanly, and to remove listeners and subscriptions during component or app teardown. For upgrades, it says to re-check Zoom's quarterly version enforcement windows before release updates.

So Lena's exit routine leaves the meeting, releases SDK resources and removes every listener it registered. Her release checklist gains a line for reviewing the quarterly enforcement window before the update goes out.